The Files API, which uploads and manages files for use across multiple Claude API calls, has the highest request size limit on the first-party Claude API: 500 MB. The Message Batches API (`POST /v1/messages/batches`), which processes large volumes of Messages requests asynchronously, comes next at 256 MB per request. Neither limit is soft. A request larger than the endpoint's maximum fails with a 413 `request_too_large` error.